**Postmortem: the gateway that rewrote our fallback credit retries**

*Background.* Our application calls claude-opus-5-5 on the Claude API through an internal gateway. It uses fallback credit (beta, header `fallback-credit-2026-07-01`): when the model refuses, the refusal can carry a token, and sending that token with the retry to a fallback model credits what the first model read from its cache.

*Symptom.* After a gateway release, retries failed with 400 errors. Most read:

```text
fallback_credit_token: request body (including render-shaping fields such as tool_choice/thinking) does not match the original refused request
```

*Triage.* We first split the 400 errors by prefix. Every token error begins with `fallback_credit_token:`, and a 400 that lacks it comes from the fallback model's own validation. A handful had no prefix, so they went to a separate ticket unrelated to the token.

*Cause 1.* The gateway had started attaching an extra beta to retry traffic only. Betas take part in the match, and one that appears on just one of the two requests can produce the message above even when the bodies are identical.

*Cause 2.* A cleanup step deleted thinking blocks from the message history before each retry. The application logged its requests ahead of that step, so its logs showed equal bodies.

*Recovery.* When a field, message or beta differs, there are two remedies: restore it, or retry without the token. By the time we understood the causes, the affected tokens were more than 5 minutes old and returned `fallback_credit_token: has expired; retry without it`. Sending those requests with no token was the only option left.

*Actions.* The gateway now sends one set of betas on both requests and leaves thinking blocks in place.